**Q: Can I write the first few words of Claude's answer for it through the Messages API? If so, do my words come back in the response?**

A: That technique is a prefill, and it works only on models that accept it (Claude 4.5 and earlier, if not retired on your platform). You write text in an `assistant` message and make it the final item in `messages`. Position matters: an `assistant` message earlier in the list is ordinary history, not a prefill. Claude carries on from your text, which lets you fix the opening format or skip a preamble.

Your words don't come back. The response contains only the continuation, so join the two parts yourself, as in this Python snippet:

```python
prefill = "The answer is ("
# message is the response to a request ending with that prefill
text = next(b.text for b in message.content if b.type == "text")
full = prefill + text
```